Resumable Messages is available in beta for Claude on Amazon Bedrock (`bedrock-runtime`) through one API only, InvokeModel. Both streaming and non-streaming InvokeModel requests work with the feature, which lets a client continue a stopped turn with a resumption token. The Converse API does not support it. On `bedrock-runtime`, Resumable Messages is also unavailable in AWS GovCloud.